The Epilepsy Foundation starts all of its work with Claude from content and context that it trusts, according to its Chief Technology and Innovations Officer, David-Alexandre Jost. He told Anthropic that this holds for everything from Sage, the Foundation's Claude-powered epilepsy assistant that answers only from medically reviewed content, to the way he writes a grant. His claim was that once this starting point is right, "the tools compound."